The top-level `output_config.effort` is an exception to the rule that `output_config` must match the refused request in a fallback credit retry (beta), which redeems a refusal's token on a fallback model. On the Claude API, Claude Platform on AWS and Microsoft Foundry, the retry can change, add or remove it. The exception doesn't hold if the token came from a message thread, or if the retry also has to leave out `thinking` or `output_config.task_budget`.